**Q: My guess is that Wiz would have ported its PDF library to Go eventually and Claude Code only saved some weeks. Does the team see it that way?**

The team lead says otherwise. Liran Benodis, who leads Wiz's Data Security Posture Management team, said in Anthropic's customer story: "This project would never have happened without Claude Code. The amount of effort and time that we would have needed to invest—we just wouldn't do it."

Benodis also gave his own estimate of the change in his team's output. "Nowadays, when we're planning our workload, we just multiply it," he said. "We can do 20 to 30 times the things we did before."